**Why a benchmark run in Claude needs a replicate**

A single measurement needs a replicate, meaning a repeat under unchanged conditions, and one benchmark run in Claude is no different. As the Claude Academy course AI Fluency for Scientists (beta) states, Claude's answer is not exactly the same from one time to the next. Repeating the run reveals the size of that variation. The 3-minute exercise built on this idea is the course's lesson 38, titled "Run it twice".